Oluwaseun administers developer tooling at a company where one team reaches Claude through Amazon Bedrock and another through Claude Platform on AWS. Both teams want Claude Code to check in with a stronger model during long tasks, and he needs to know who can have it.

The feature is the advisor tool, which is deprecated and tied to the provider. It works with the Anthropic API, Claude Platform on AWS, and Claude Models on Google Cloud (Anthropic managed). On the latter two, it needs Claude Code v2.1.300 or later. It is not available on Amazon Bedrock, Google Cloud's Agent Platform, or Microsoft Foundry.

The Bedrock team cannot use it. The Claude Platform on AWS team can, once its installs are at v2.1.300 or later. On that platform the advisor turns off on January 20, 2027 UTC with Claude Code v2.1.353 or later.